# Worked example: asking for a GitHub username with MCP form mode elicitation

Elicitation is the Model Context Protocol (MCP) feature that lets a server ask the user for more information, through the client, while it is processing a request. This example follows one form mode exchange under the 2026-07-28 specification. Form mode collects structured data directly through the MCP client.

**Step 1.** The client sends `tools/call` with id 1. The server finds that it needs the user's GitHub username before it can go on.

**Step 2.** Instead of a final result, the server replies with an `InputRequiredResult`. The question itself is an `elicitation/create` request placed inside `InputRequiredResult.inputRequests`:

```json
{
  "method": "elicitation/create",
  "params": {
    "mode": "form",
    "message": "Please provide your GitHub username",
    "requestedSchema": {
      "type": "object",
      "properties": {
        "name": {
          "type": "string"
        }
      },
      "required": ["name"]
    }
  }
}
```

The `message` explains to the person why input is needed. The `requestedSchema` describes the expected answer, here an object with one required string called `name`.

**Step 3.** The client presents its elicitation UI, and the user supplies the requested information.

**Step 4.** The client retries `tools/call` under a new id, 2. The user's answer travels inside `inputResponses` on that retried request:

```json
{
  "action": "accept",
  "content": {
    "name": "octocat"
  }
}
```

**Step 5.** With the username in hand, the server returns the result for id 2.

The same two locations apply to URL mode, the other elicitation mode, which sends the user to an external URL: the request goes out in `InputRequiredResult.inputRequests` and the client's result comes back in `inputResponses`.